A logistics company runs two kinds of Claude traffic through Google Cloud: an internal dispatch assistant and a throwaway prototyping tool. The team wants Anthropic's extra safeguards on the dispatch assistant only, and a developer goes looking for a per-request flag or a per-model switch.

Enterprise Frontier Safeguards (EFS), currently in beta, is scoped to the workspace. On Claude Models on Google Cloud (Anthropic managed), once EFS is turned on for a workspace, it covers every request to every model in that workspace. The way to cover only part of the traffic is to split it across separate workspaces: put the dispatch assistant in a workspace with EFS and leave the prototypes in one without it.

The dispatch assistant can't stay in the Default Workspace for this, because the Default Workspace can't use EFS.